A developer who adds a `get_weather` function to an existing Claude API integration does not need a new way to track token consumption. The response to a prompt with tools states how many input tokens were sent and how many output tokens were generated, just as the response to a plain prompt does. Both numbers appear in the reported `usage` metrics. Some server tools, which run on Anthropic's infrastructure, add usage-based charges on top of those tokens.